Mei operates a gateway that takes Claude Code traffic and sends some of it to Amazon Bedrock and some to Google Cloud's Agent Platform, Google Cloud's Claude endpoint formerly called Vertex AI. Both destinations started returning `400` errors that mention `output_config`, often with `Extra inputs are not permitted`. She assumed one field meant one header to look for.

The field covers more than one capability. In Claude Code, the `output_config` body field carries effort settings, the format for structured outputs, and task budget settings. Each of the three pairs with its own beta header. When that pairing breaks, Amazon Bedrock and Agent Platform upstreams answer with a `400` naming `output_config`.

Mei's fix at the gateway is to forward the field and its headers together, covering all three settings and not just the first header she identifies.